Implied valuation is one of the typical content areas of a transaction comparables slide in the pitch-deck skill's content mapping reference, part of Anthropic's anthropics/financial-services repository. It is obtained by applying the valuation multiples from the transactions, EV/Revenue and EV/EBITDA, to the subject company's own metrics. The reference's verification questions for this slide include "Is implied valuation clearly labeled as illustrative?"